An online retailer had two internal tool servers working with Claude, one for orders and one for returns. A developer then added a third, for pricing, to an empty outbound list, and the proxy stopped reaching the first two.

The retailer uses an MCP tunnel in Claude Enterprise, deployed with Helm, with the chart's egress policy on. The list is the top-level value `networkPolicy.egress.mcpServers`. While it is empty, a default rule allows all pods in the release's namespace. That default rule ends as soon as the list gets its first entry, which here removed the allowance that the orders and returns servers relied on.

The repair is to list orders and returns alongside pricing, then apply the change. Whenever a Model Context Protocol (MCP) server goes into an empty list, every other server should go in with it.